**I assumed each position in a text embedding has a defined label, like one number for formality and another for happiness. Where do I look those up for my Claude RAG project?**

Those labels aren't something you can read off. A text embedding is the list of numbers an embedding model produces to represent the meaning of some text, and each number is essentially a score for some quality of that text. However, nobody knows precisely what each number represents.

The embedding model learns the meaning of each dimension during training, and that meaning isn't directly interpretable by humans. Descriptions such as "how happy the text is" or "how much the text talks about oceans" are useful for picturing the idea, but they're only conceptual examples.